Evidence that a Claude Enterprise MCP tunnel gained a new certificate authority (CA) arrives through Anthropic's content delivery network (CDN), whichever record an administrator consults. There are two such records. One exists only if the Compliance API is turned on for the organization. The other is the page for that tunnel in claude.ai, found under **Organization settings > Tunnels** (https://claude.ai/admin-settings/tunnels).